**Troubleshooting: the Security posture results endpoint returns 404**

*Symptom.* A request to the Compliance API endpoint that returns Security posture results, the ratings of an organization's Claude settings against Anthropic's recommended controls, comes back with 404.

*Check the plan and organization type.* Claude Console organizations, and organizations on any plan other than Claude Enterprise, get 404 from this endpoint. The Activity Feed, the Compliance API's record of changes, also holds no Security posture activities for them.

*Check the three availability conditions.* The organization must be on Claude Enterprise, Security posture must be available to it, and its parent organization must have the Compliance API enabled. These same conditions govern whether the Activity Feed records attestation activities, which are created when people state how the organization stands on a control.

*Check whether the page is off.* When the Security posture page has been turned off for an organization, the endpoint answers 404 for that organization until the page is turned back on. Retrying with a key for the parent organization does not help, because that key receives the same 404.

*If every check passes.* Some organizations get 404 even though the three conditions hold and the page has not been turned off. A 404 alone therefore does not prove that one of those conditions has failed.

*Separate requirement: the key.* Access also takes a Compliance Access Key with the matching scope. For the results endpoint, that scope is `read:compliance_org_data` or `read:org_audit`. Reading Security posture activities from the Activity Feed takes `read:compliance_activities` or `read:org_audit` instead.